Four reports, Profit and Loss, Balance Sheet, Cash Flow and Aging, can be requested by asking Claude in chat. A user might ask for the Cash Flow report for one quarter and then compare it with the quarter before, since any period is allowed and cross-period comparison is supported. These requests go through the Zoho Books plugin, as its listing in the Claude marketplace describes.